**Q: Am I right that `anthropic_beta_environments` doesn't force me to pass any arguments?**

That's right. The schema of the `anthropic_beta_environments` data source in the Anthropic Terraform provider (public beta) lists no required arguments. It has three optional ones. `betas` is a List of String holding extra values for the `anthropic-beta` header. `include_archived` is a Boolean that includes archived environments in the response. `max_items` is a Number that caps how many items are fetched. This block sets two of the three:

```hcl
data "anthropic_beta_environments" "example" {
  include_archived = true
  max_items        = 10
}
```

The environments come back in the read-only `items` list.